**I'm nervous about capping spend on a long Claude Managed Agents job. If the money runs out halfway, do I lose the whole session and have to start over?**

Nothing is lost. A Managed Agents session that reaches its session budget (the hard spend cap set at creation) pauses. Its status becomes `idle`, and the attached `stop_reason` is `budget_reached`. It does not move to `terminated`, the irreversible state in which a session is unusable. The conversation history and the sandbox both stay as they were. To continue, change the budget or remove it, and the paused work resumes automatically, with no separate restart step.